**`external_storage.activate` and `external_storage.delete` (Anthropic Python SDK, beta)**

`client.beta.organization.external_storage.activate(external_storage_id)` activates an organization's external storage entry. It is its own method, distinct from `create`, and it sends POST /v1/organizations/external_storage/{external_storage_id}/activate and returns `BetaExternalStorage`. The sibling method `delete(external_storage_id)` sends DELETE /v1/organizations/external_storage/{external_storage_id}, and its return type is `BetaDeletedExternalStorage`. Both belong to the SDK's beta namespace and take only the ID.

```python
# client: an SDK client
client.beta.organization.external_storage.activate(external_storage_id)
client.beta.organization.external_storage.delete(external_storage_id)
```